**Looking at the Datarails FinanceOS tools for Claude, it seems each aggregation tool has a matching one for fetching the result. Am I reading that right?**

You are. The Datarails FinanceOS connector lists start tools and result tools in pairs, both for aggregations and for distinct values, and each comes in a `by_alias` form and a `by_id` form. That makes eight tools:

```
start_aggregation_by_alias        get_aggregation_result_by_alias
start_aggregation_by_id           get_aggregation_result_by_id
start_distinct_values_by_alias    get_distinct_values_result_by_alias
start_distinct_values_by_id       get_distinct_values_result_by_id
```

Each `start_` name on the left has a counterpart on the right that begins with `get_` and contains `result`. These four `start_` tools are the only ones with that prefix among the connector's 24.